**Q: Okay, I might be missing something obvious. I want the cache marker on my Claude system prompt specifically, but `system` is a string, so there's nowhere to attach anything. How is this done in Python?**

Switch `system` from a string to a list of text blocks. Each block is a dictionary with `"type": "text"` and a `text` field, which gives you a place to add the `cache_control` key that marks it for prompt caching:

```python
import anthropic

client = anthropic.Anthropic()
response = client.messages.create(
    model="claude-opus-5-6",
    max_tokens=16000,
    system=[{"type": "text", "text": "You are an expert on this large document...", "cache_control": {"type": "ephemeral"}}],
    messages=[{"role": "user", "content": "Summarize the key points"}]
)
```

Marking a block this way is called manual cache control in the Claude API. The entry uses the default time-to-live of 5 minutes.